**Does the CodeWords builder get better over time, or does it stay the same until someone on the team changes it?**

Anthropic's case study of CodeWords says that it improves itself. Cody, the Claude-powered AI workflow builder in Agemo's CodeWords platform, self-improves through continuous learning as it orchestrates new workflows and generates new code that follows CodeWords' rules and standards. The study also names a mechanism at the product level: CodeWords reviews product usage and suggests updates to its own context, the surrounding information that it combines with Claude's code generation to understand requests. The study listed self-improvement without technical intervention among the things users need from an automation system.